Three servers run an observatory's telescope-scheduling agent, and each gathers the same twelve functions for Claude into a Python `set` before building the request. Identical questions sometimes reuse earlier processing and sometimes do not, with no visible pattern.

The Claude API's prompt cache is keyed on the exact bytes of the rendered prompt, and `tools` renders first, before `system` and `messages`. Iterating a `set` is non-deterministic, so the same twelve definitions can arrive in a different order. A different order alters the very start of the prefix, which invalidates everything after it. The list needs deterministic serialization, and sorting the tools by name provides it:

```python
tools = sorted(tool_list, key=lambda t: t["name"])
```

With that step applied before every request, each server renders the same opening bytes and cache hits stay stable as long as the definitions themselves do not change.